**Month-end question from someone who only does the books: where does our Claude spend on Microsoft Foundry show up, and what unit is it counted in?**

It appears on your Azure bill. Claude in Microsoft Foundry is billed through the Azure Marketplace, and the unit is the Claude Consumption Unit, abbreviated CCU. Azure Marketplace billing for Claude works on two clocks: consumption is metered every hour, while the invoice is issued once a month. That invoice is in arrears, meaning it covers usage that has already happened. So when you reconcile, look for CCU-denominated charges from the Azure Marketplace on the monthly Azure invoice, covering the Claude calls your team already made through Foundry.